Looking up one known Claude Tag Bundle credential, rather than listing them all, takes two IDs. In Python, the credential ID that starts with `apc_` comes first with no keyword, and the Bundle ID that starts with `capp_` follows as `bundle_id=`. Claude Enterprise organizations, the only ones with access to the beta Claude Tag API, pass these to the `retrieve` method:

```python
client = anthropic.Anthropic()

credential = client.beta.organization.claude_tag.bundles.credentials.retrieve(
    "apc_01SvpyRQK3nN6eH9uhRA7n1q",
    bundle_id="capp_011CZkZjLP1cWxj5EtMmdgbq",
)
```